# Worked Example: A 10-Second Zoom Video SDK Token That Meets the 2-Hour Rule

Zoom Video SDK authenticates users with a JWT (JSON Web Token). According to the Video SDK authorization reference in the partner-built Zoom plugin for Claude, Zoom requires that `exp - iat >= 2 hours`, where `iat` is the issued-at timestamp and `exp` is the expiration timestamp. The same reference recommends short-lived tokens for security, and it satisfies both aims by backdating `iat`:

```javascript
const iat = Math.floor(Date.now() / 1000) - 7200; // 2 hours in the past
const exp = Math.floor(Date.now() / 1000) + 10;   // 10 seconds from now

const payload = {
  app_key: SDK_KEY,
  tpc: topic,
  role_type: role,
  user_identity: userIdentity,
  iat: iat,
  exp: exp
};
```

Suppose `Math.floor(Date.now() / 1000)` returns 1700000000 for both lines. Then `iat` is 1699992800 and `exp` is 1700000010. The difference is 7210 seconds, which is 10 seconds more than the 7200 seconds in 2 hours, so the requirement holds. The token still expires 10 seconds after generation. That window is sufficient because the token is generated just before joining.

The other four claims describe the application and the joiner. `app_key` holds the SDK Key, and `tpc` holds the topic, which is the session name. `role_type` is 0 for a participant and 1 for a host. `user_identity` is an optional unique user identifier.

To finish, the reference's server-side Node.js example loads the `jsonwebtoken` package and signs the payload with the SDK Secret:

```javascript
return jwt.sign(payload, sdkSecret, { algorithm: 'HS256' });
```

That example writes `user_identity: userIdentity || ''`, so a missing identifier defaults to an empty string.